**Q: My MCP server drops idle carts after a day. Where should I write that down so the model actually knows?**

Put it in the description of the tool that creates the cart. In the Model Context Protocol (MCP) specification 2026-07-28, state that spans tool calls is tracked through a handle, an identifier your creation tool returns and later tools accept as an argument. Handles outlive any single connection, so the end of a connection doesn't define how long the state lasts.

The specification's non-normative guidance says the server's retention policy should therefore be stated in the creation tool's description, with wording such as "baskets expire after 24 hours of inactivity". Placed there, the policy is visible to the model at the moment it decides whether to create state.